**The `code_execution_20260120` caller tag in responses**

`code_execution_20260120` is the tag that Claude API response blocks always use for the caller in programmatic tool calling, the feature that lets Claude's code call your tools from a code execution container. The tag does not follow the tool version that the request declared. A request that lists `code_execution_20260521` still receives `tool_use` blocks whose `caller` field, which records how the tool was called, looks like this:

```json
"caller": {
  "type": "code_execution_20260120",
  "tool_id": "srvtoolu_abc123"
}
```